A vendor sent Omar their database tool server as one packaged file, `db.mcpb`. He maintains his team's Claude Code plugin and was about to unpack the file and work out a launch command by hand.

That step isn't needed. The file is an MCPB bundle, a packaged MCP server, and the `mcpServers` key in the plugin's manifest, `.claude-plugin/plugin.json`, accepts one directly:

```json
{
  "name": "my-plugin",
  "mcpServers": "./servers/db.mcpb"
}
```

The value can be a path inside the plugin, as here, or an `https://` URL. Claude Code takes both the `.mcpb` extension and the older `.dxt`. Omar doesn't pick the server's name in `plugin.json`, because it comes from the `name` field in the bundle's own manifest.